Kenji runs an agent in a CI pipeline. Job one saves the conversation's ID, job two lands on a different worker and uses that ID, yet the earlier conversation cannot be picked up.

The Claude Agent SDK writes each session, the agent's conversation history, to a file that is local to the machine that created it. An ID alone does not carry that history to another host, which affects CI workers, ephemeral containers and serverless setups.

Kenji has three routes. He can pass a session store (`sessionStore` in TypeScript, `session_store` in Python) so transcripts are mirrored to his own backend. He can move the session file to the new host before calling `resume`. Or he can skip resuming altogether, keeping the results he needs and passing them into the prompt of a fresh session.